Recording past event IDs is only part of the work when a Java client rejoins a Claude Managed Agents session. A dedupe filter skips every event found in the history, and that includes a tool call that paused before the connection dropped and was never answered. While listing past events with the Anthropic Java SDK's beta call `client.beta().sessions().events().list(session.id())`, the client looks for such calls and allows or denies them the same way it would during ordinary streaming. The calls to look for have no confirmation, have no result, and carry the evaluated permission `ask`.